**An attacker who never talks to the agent**

Someone who can shape a web page, an email or a ticket has a way to influence your agent without addressing it. A tool retrieves the text, a script passes it on, and the agent may be redirected or may take the words for the result of a call that remains open. A risky step therefore needs a hold that doesn't depend on how the agent interprets a result. The redirection attempt is indirect prompt injection, and it is why tool output counts as untrusted with async tools in Claude Managed Agents (beta).